**Two worries about our Claude support agent: roadmap chatter and name-dropping rival companies. Got exact wording I can borrow?**

Anthropic's Python car insurance chatbot example has a line for each, as rules 3 and 5 of its `ADDITIONAL_GUARDRAILS` string, the constant that holds the prompt's dos and don'ts. With the other three rules left out:

```python
ADDITIONAL_GUARDRAILS = """Please adhere to the following guardrails:
3. Do not speculate about future product offerings or company plans.
5. Do not mention any competitor's products or services.
"""
```

Rule 3 applies when someone asks whether a new policy type is coming next year or what the company intends to launch. Rule 5 applies when a customer invites a comparison with another insurer's offering. Neither sentence mentions insurance, so both can carry over to a support prompt for a different business without rewording.